Workers outside the sandbox chart (on Kubernetes) or outside the stack (on Docker Compose) need separate handling before a self-hosted Claude Managed Agents upgrade. Stop each of their sessions gracefully, and send those requests to your own server, not to `api.anthropic.com`. Before moving on, wait until no work item is `stopping`.